**Listing an organization's academy enrollments from Rust**

Academy enrollments for an organization are read with `GET /v1/organizations/academy/enrollments`, a path that carries no ID segment. The Anthropic Rust SDK hands the awaited result back as `Page<BetaAcademyEnrollment>`. Listing is the only enrollment operation on offer in this beta resource. The call takes an `EnrollmentListParams` value, and its name is `list`, reached through `client.beta().organization().academy().enrollments()`.

```rust
// enrollment_params: EnrollmentListParams; returns Page<BetaAcademyEnrollment>
client.beta().organization().academy().enrollments().list(enrollment_params).await
```